**`Installation was killed before it could finish (exit code <N>)` in Claude Code**

`Installation was killed before it could finish (exit code <N>)` is printed by the Claude Code install script for macOS and Linux when a signal terminates the `claude install` step, with the actual exit code in place of `<N>`. An explanation that the system probably ran out of memory follows in one case only: exit code 137 on Linux, which means that the process received SIGKILL. For every other fatal signal, and for 137 on macOS, the script leaves that explanation out.